**Letting a tool run while keeping its output from Claude**

When Claude sees a line like `Bash ran, and a plugin withheld its result:` followed by a reason, a Claude Code mod let the tool run successfully and then replaced what came back. The tool's effects remain, because withholding a result reverses nothing. A `tool.call` hook produces this by first awaiting `next(e)` and then returning `{ deny: reason }`, so Claude reads the reason instead of the value `next` returned.

```javascript
await next(e)
return { deny: 'The result is not shown. Move on to the next step.' }
```